**Q: Am I right that in a Claude Code slash command I can list Bash for one program, say git, instead of listing Bash in general?**

Yes. In the example slash commands of the plugin-dev plugin's command-development skill (anthropics/claude-plugins-official), the `allowed-tools` frontmatter field is a comma-separated list of tools, and Bash entries are scoped to a command with a pattern in parentheses. The `/review` example pairs file reading with git:

```
allowed-tools: Read, Bash(git:*)
```

Other examples scope Bash to the programs they work with. `/test-file` has `allowed-tools: Bash(npm:*), Bash(jest:*)`, `/deploy` has `allowed-tools: Bash(kubectl:*), Read`, and `/git-status` has `allowed-tools: Bash(git:*)`. Tools such as `Read` and `Grep` are listed by name alone, as in `/security-review`, which has `allowed-tools: Read, Grep`.